**We restrict models in Claude Code so that only an older Opus is allowed. I was told a flagged request in that setup just ends in a refusal. Still true?**

That describes the behavior before Claude Code 2.1.314. The October 30, 2026 release changed flagged requests so that they retry on another model, where they used to end in a refusal. The change covers the case where `ANTHROPIC_DEFAULT_OPUS_MODEL`, `availableModels` or `deniedModels` leaves only an older Opus model available, and also the case where those settings leave no Opus model at all. If your restriction comes from any of those three, expect a retry on another model on 2.1.314 or later.